# Worked example: opening and activating a matter

A practitioner using the AI Governance plugin (`ai-governance-legal`) from Anthropic's claude-for-legal repository has matter workspaces enabled and wants to work on a matter with the slug `acme-msa-2026`. The plugin's matter-workspace skill keeps each matter's files in a separate folder named by its slug.

**First attempt.** The practitioner runs:

```
/ai-governance-legal:matter-workspace switch acme-msa-2026
```

The skill tells Claude to confirm that `matters/acme-msa-2026/matter.md` exists. It does not exist yet, so Claude is to offer `/ai-governance-legal:matter-workspace new <slug>`.

**Intake.** The practitioner runs `new` and answers the intake interview. No conflicts check happens here. The skill treats conflicts as the practitioner's or firm's job, and the intake captures only what the user declares.

**Overrides.** Suppose the client wants a longer limitation-of-liability (LoL) cap than the practice playbook sets. That goes under "Matter-specific overrides" in `matter.md`, the section for deviations from the practice-level playbook that apply to this one matter only. The template's sample wording is "LoL cap: client requires 24 months, not house standard 12." Its other samples cover tone and governing law.

**History.** The matter's `history.md` starts with a dated "Matter opened" entry noting that intake was completed, the slug, the active status and any initial context worth keeping beyond `matter.md`. The log is append-only, and newer entries go at the top.

**Second attempt.** Running `switch` again now finds the file. Claude edits the practice-level CLAUDE.md to read `Active matter: acme-msa-2026` and shows the `matter.md` summary for the practitioner to confirm it is the right matter.

**At the end.** Closing the matter later archives it without deleting it. The skill does not enforce retention, and retention policy is out of its scope.